`model`, `system`, `tools`, `mcp_servers` and `skills` are top-level fields on `POST /v1/agents` in Claude Managed Agents. Together they define an agent, the stored configuration that sessions run. A session cannot be started without the ID of an agent that already exists, and this ordering has no exceptions, so the agent request comes before any session request:

```
POST /v1/agents     model, system, tools, mcp_servers, skills
POST /v1/sessions   agent: "agent_abc123"
```

Passing `model`, `system` or `tools` as top-level fields to `sessions.create()` is a mistake, because they belong to `agents.create()`.